The Design plugin, Anthropic's design productivity plugin for Cowork and Claude Code, is installed with two commands run in order:

```bash
claude plugin marketplace add anthropics/knowledge-work-plugins
claude plugin install design@knowledge-work-plugins
```

The first command adds the `anthropics/knowledge-work-plugins` repository as a plugin marketplace. The second installs the plugin itself, which is identified as `design@knowledge-work-plugins`, with the plugin name `design` before the `@` sign and the marketplace name after it.